**A vendor I don't know sent us an Agent Skill for Claude and we really have to use it. What should I check? I've already skimmed the SKILL.md.**

Skimming one file isn't enough for a Skill of unknown origin. Audit everything in the bundle before use: `SKILL.md` (the Skill's required instruction file), each script, any images, and all other resources. As you read, look for three kinds of warning sign:

- network calls you wouldn't expect
- unusual patterns of file access
- operations that don't fit the Skill's stated purpose

Approach the decision as you would installing software. The need for care is highest when the Skill is going into a production system that can reach sensitive data or perform critical operations.